To protect participants' rights and welfare, a trial emphasizes that the quality of their medical care will not suffer if they decline to take part. They must also hear that joining is voluntary and that withdrawal is possible at any time, without prejudice. No study-specific procedure happens until the form is signed and the consent process is recorded, with its date, in the source document; a copy of the consent document goes to the participant. These commitments are sample wording, meant to be customized, in FDA-Clinical-Protocol-Template.md from Anthropic's anthropics/healthcare clinical-trial-protocol skill.